**Carrying earlier turns forward through a multi-step Claude task**

By the third request of a tool-using task, the conversation already contains the user's ask, Claude's earlier replies and the tool results. All of it should travel with the new Claude API request. The tidy way to arrange that in Python is to create one list at the start, put the user's request in it, and add each new turn at the end instead of writing the array out again per call. That list is the value of the `messages` argument of `client.messages.create`.

```python
messages.append({"role": "assistant", "content": response.content})
messages.append({"role": "user", "content": tool_results})
# the next request passes messages=messages
```